**How Claude requests several tools at once**

When a request calls for two or more tool calls, Claude is able to ask for all of them in one response instead of spreading them over several turns. The ability is native, although some Claude versions don't use it as much as expected. In the message itself, each requested call appears as a separate entry called a tool use part (ToolUse), so an application built on Claude with Amazon Bedrock may find several tool use parts inside a single assistant message.